**I'm on Windows and I know I trusted this project folder already, but Claude Code background sessions still report "Workspace not trusted". Could that be a bug?**

It could be, if your version is older than v2.1.286. On Windows, those versions could show `Workspace not trusted` for a background session in a directory you had trusted earlier, when the saved trust record spelled the path with a different letter case. Updating to v2.1.286 or later resolves it.

Outside that case, the error ordinarily means the directory isn't trusted and the workspace trust dialog couldn't appear. You clear that by running `claude` in the directory the message names, accepting the dialog, and retrying the command.